**Does the 2026-09-15 Java SDK breaking change affect classpath apps?**

An application that loads the SDK from the classpath, even on Java 8, sees no change from the breaking change listed on 2026-09-15. In that release the jars started shipping as Java Platform Module System (JPMS) modules through a multi-release `module-info`, and the platform backend modules received module descriptors. The release was Anthropic Java SDK 2.63.0.